The owner of a family advisory practice wants to go through a client's investments position by position. Her portfolio software is connected to Claude, yet its tools offer only account lookups, today's value and reports. She needs to know where the detail will come from.

Under the Claude for Financial Advisors plugin from Anthropic, it comes from her. The plugin's rules in `partials/rules/report-only-systems.md` say that a portfolio system of this kind supplies no holdings, so the holdings come from the advisor. That includes their quantity, market value and cost basis. The advisor can provide them in three ways: an upload, an export or a paste. Claude is told not to fill the gap by other means, because holdings are never inferred from a current value or from a report.